**How long does the earnings-reviewer workflow expect the analysis and the charts to take?**

The earnings-analysis skill, part of the earnings-reviewer agent plugin in Anthropic's financial-services GitHub repository, allots 2-3 hours to Phase 2 (Analysis) of its earnings update workflow and 1-2 hours to Phase 3 (Chart Generation). Phase 2 runs from Step 5 to Step 11. Those seven steps are beat/miss analysis, segment/geographic/product analysis, margin analysis, guidance analysis, updating the financial model, updating the valuation and price target, and assessing the impact on the rating. Phase 3 has a single step, Step 12, which produces the charts for the report.